**Resuming at `paused_at_step`**

`paused_at_step` is the intake form field in Anthropic's claude-for-manufacturing plugin that names the Chain 1 (RFQ to quote) step an inquiry is waiting at. To resume, a new session brings in the Open work page, reads the line for that RFQ reference, opens the intake form from the page's copy and continues at that step rather than starting the inquiry again. The saved form keeps `open_questions` word for word, numbered as sent, which lets the session match answers to questions without guessing.